A developer at a travel agency has a snippet he pastes into every container behind the office's outbound gateway: three variables, an exclusion list of internal hosts, and a username and password. He is about to reuse it for the stack that connects the agency's itinerary server to claude.ai.

An MCP tunnel stack for Claude Enterprise needs less. On a network with a forward proxy, the setup component and the tunnel client take its address from `HTTPS_PROXY`:

```yaml
HTTPS_PROXY: http://proxy.example.corp:3128
```

The address begins with `http://`, even though the variable's name says HTTPS. `HTTP_PROXY` must stay unset. The exclusion list can go too: `NO_PROXY` is not needed, since connections to Anthropic are the only ones that use the forward proxy. When the forward proxy demands credentials, the preferred fix is a rule that lets the stack pass without them.